**Q: I always crank every setting to the top. When is `xhigh` effort on Claude Opus 5 justified, and when am I just burning tokens?**

Step up to `xhigh` for demanding coding and agentic work. Effort is the parameter that sets how much Claude Opus 5 thinks, and its default is `high`, which is the place to begin. From there you can move in either direction. The `low` and `medium` settings produce strong quality while using a fraction of the tokens and latency of the higher ones, so they deserve liberal use wherever results hold up.

Your own evals should make the decision. Run representative tasks at several levels, keep the cheaper setting where quality holds, and go above the default for the hard coding and agentic jobs.